**OTel collector needs a secret header. Mixed macOS/Windows fleet on Claude Desktop 3P. Is there a separate Windows field like the model credential one has?**

No. In the Enterprise Admin Console, a script that supplies a header for your OpenTelemetry collector goes in the **OTLP headers helper script** field, and that field holds a single path.

To give Windows users a different path, use a permission policy, which overrides settings for one group of users. Create or edit the policy for your group of Windows users under **Organization settings > People > Permission policies**, and set **OTLP headers helper script** there to the Windows path. Install the script on every device in a folder that only administrators can change.